Goodwill and intangible amortization matter for GAAP earnings per share, so an accretion/dilution model should include purchase price allocation, the assignment of the price paid across what was acquired. The model should also report adjusted (cash) EPS next to GAAP EPS wherever that is relevant. Both points are guidance that the merger-model skill, in Anthropic's GitHub repository anthropics/financial-services, gives to Claude.